**What are the baseline permissions Claude's Microsoft 365 connector asks for? And why does the consent include write access when we haven't turned writing on?**

For work or school accounts there are five basic permissions. `User.Read` signs the user in and reads their profile, and is the basic requirement. `openid` allows sign-in with an organizational account, `offline_access` maintains access to data, `email` shows the email address, and `profile` shows basic profile information. Separate permissions cover areas such as mail, calendar, chat, and files. Write permissions appear because they are requested as part of the updated consent set, but the connector uses them only when write tools are enabled.